# Worked example: checking a Claude Code task against the BAA

A developer belongs to a Claude Enterprise organization with the HIPAA configuration applied, the setting that brings Claude Code (local mode) and Cowork (local mode) under the Business Associate Agreement (BAA). She signs in to Claude Code in the terminal with her Claude Enterprise account, and it connects directly to Anthropic, so the session is covered. She checks each feature she plans to use.

**Model.** She wants Claude Fable 5, one of the Covered Models, which need 30-day data retention. It is available and covered here. Had her organization been on zero data retention (ZDR) for Claude Code, the model would be unavailable in Claude Code without express authorization from Anthropic for that organization.

**Input.** She prefers to speak her instructions. Voice dictation is available without Owner action and is covered, along with transcription, voice mode and read-aloud.

**Parallel work.** The task suits a dynamic workflow, which runs many subagents from a script. The feature is covered but turns out to be off, so she asks an Owner to enable it in **Organization settings > Claude Code**.

**Repetition.** To rerun the job later she uses a scheduled task in the Code tab of Claude Desktop, which an Owner has already turned on. Scheduled tasks in the Code tab and Cowork run on her computer and are covered, while scheduled tasks that run in the cloud are not available.

**Usage.** Claude Code usage analytics is not available under the configuration, so she runs the covered terminal reports instead:

```
/usage
/stats
/insights
```